**Is there something in the Claude marketplace for Visier? What is it meant for?**

Yes. Visier has a listing in the Claude marketplace at claude.com/marketplace/plugins/visier, and the page has an "Add to Claude" button for adding it. The listing sums up its purpose in one line: "Find people, productivity and business impact insights." Once the integration is added, you put questions to Vee about the people and work data you hold in Visier. The listing states one prerequisite, which is a Vee subscription.